`.claude/hookify.*.local.md` is the naming pattern for rule files in hookify, a plugin in Anthropic's claude-plugins-official repository. The files sit in the project's `.claude` directory, with one example being `.claude/hookify.dangerous-rm.local.md`. As its first numbered step, the `/hookify:list` command has Claude locate them by running the Glob file-search tool with this pattern:

```
pattern: ".claude/hookify.*.local.md"
```